**I'm writing an error handler for the Claude Tag API. Do I need a new parser, and what should I switch on?**

No new parser is needed. The Claude Tag API, a beta for Claude Enterprise organizations, returns errors in the standard Claude API error shape.

Switch on two things, in order. Where one HTTP status has several possible causes, the response can include `error.details.error_code`, which identifies the specific cause, so look at that first. The field isn't always present, so your handler needs a fallback: with no code, decide what to do from the HTTP status.

If you call the API through a client SDK or the `ant` CLI, install the latest version before you start troubleshooting.